J.P. Morgan Asset Management announced a connector that brings 55ip's ActiveTax Technology® into Claude for Financial Advisors. The announcement came in the month before Anthropic's November 9, 2026 article on JPMorganChase's use of Claude. According to Anthropic, the connector puts tax-aware portfolio transition analysis into the daily work of advisors.